The growth manager of an online bookshop has a list of past customers. She wants her Spotify ads to reach those people and others like them, and the list will need refreshing later.

The audiences component of the Spotify Ads API plugin, found in the Claude marketplace, manages Spotify Ads API audiences. It uploads or replaces customer lists, which covers both her first upload and the later refresh. It creates lookalikes, the option that matches her wish to reach similar people.

The component does more than handle lists. It creates custom audiences of two types, web-event and ad-engagement. It lists, gets and edits audiences, and it inspects eligible datasets. She can ask for any of these in natural language, as with the rest of the plugin.